To avoid interruptions, Rafael, an operations coordinator, set his local Cowork session in the Claude Desktop app to skip all approvals. Claude then names a file in his Downloads folder, which isn't connected to the session, for an artifact. The Artifact tool result begins:

```text
Reading a local file from outside this session's connected folders, or through a link, needs the approval card, and no one can answer it in this Cowork session.
```

Claude Code couldn't confirm that the file is a regular file within the connected folders. Reading it would need an approval card, and a session that skips all approvals can't show one, so Claude Code refuses the read. If the file couldn't be examined at all, the message names that failure instead, starting for example with `cannot read file_path (ENOENT)`. Rafael copies the file into a connected folder and asks again.